Before writing any integration code, a site reliability engineer at a concert ticketing startup wants one terminal command that shows whether he can fetch the records of security sign-offs from his Claude organization. He is unsure which header carries the credential.

A single cURL call to the Compliance API Activity Feed answers the question. The Compliance Access Key, which needs the `read:compliance_activities` or `read:org_audit` scope, goes in the `x-api-key` header:

```bash
curl --fail-with-body -sS -G \
  "https://api.anthropic.com/v1/compliance/activities" \
  -H "x-api-key: $ANTHROPIC_COMPLIANCE_ACCESS_KEY" \
  -H "anthropic-version: 2026-10-21" \
  --data-urlencode "activity_types[]=org_security_control_attestation_updated" \
  --data-urlencode "created_at.gte=2026-10-20T00:00:00Z" \
  --data-urlencode "order=asc" \
  --data-urlencode "limit=5000"
```

The `activity_types[]` filter restricts the response to Security posture activities. `created_at.gte` marks the earliest creation time to read, and `order=asc` returns the oldest first. An empty `data` array is still a valid result.